**Reference card: TypeScript clients for Claude on AWS and Microsoft Foundry**

Start from what the deployment targets, then read across to the npm package and the client class.

| Target | Package | Client |
|---|---|---|
| Amazon Bedrock, `bedrock-mantle` endpoint | `@anthropic-ai/bedrock-sdk` | `AnthropicBedrockMantle` |
| Amazon Bedrock, `InvokeModel` API on the `bedrock-runtime` endpoint | `@anthropic-ai/bedrock-sdk` | `AnthropicBedrock` |
| Claude Platform on AWS | `@anthropic-ai/aws-sdk` | `AnthropicAws` (beta) |
| Microsoft Foundry | `@anthropic-ai/foundry-sdk` | `AnthropicFoundry` |

**Reading the AWS rows.** Amazon Bedrock and Claude Platform on AWS are different platforms with different packages. A project that says only "we use AWS" hasn't yet given enough information to choose, so establish the platform first. If the answer is Bedrock, establish the endpoint next, because both Bedrock clients arrive in the same install and each one pairs with its own endpoint.

**Supplying a workspace ID.** `AnthropicAws` takes the ID either as the `workspaceId` constructor option or from the `ANTHROPIC_AWS_WORKSPACE_ID` environment variable. The same pattern appears outside this table in `AnthropicGoogleCloud`, the beta client for Claude Models on Google Cloud (Anthropic managed), which accepts `workspaceId` or reads `ANTHROPIC_GOOGLE_CLOUD_WORKSPACE_ID`.

**Example.** A TypeScript service calls `InvokeModel` on `bedrock-runtime` and also sends requests to Microsoft Foundry. It needs two installs:

```bash
npm install @anthropic-ai/bedrock-sdk
npm install @anthropic-ai/foundry-sdk
```

Its clients are `AnthropicBedrock` and `AnthropicFoundry`. If the Bedrock traffic went to `bedrock-mantle` instead, the package would stay the same and the class would become `AnthropicBedrockMantle`.